Dmitri handles offboarding at an agency where contractors rotate between client projects. His current method for proving that someone left a workspace is a folder of before-and-after screenshots.

A query to the Claude Compliance API replaces the screenshots. Removing a member from a workspace produces a `platform_workspace_member_removed` activity in the feed:

```
GET /v1/compliance/activities?activity_types[]=platform_workspace_member_removed
```

The record holds `user_id`, the tagged ID of the removed member, and `workspace_id`, the workspace they were removed from. Dmitri matches the departing contractor's tagged ID against `user_id` and collects the `workspace_id` values to see which removals took place. Since a short page doesn't mean the list has ended, he continues fetching until `has_more` is `false` before deciding that a removal is missing.